`mail` settings on a self-hosted Claude Managed Agents server don't apply to earlier findings. If a daily risk detection check found sessions while the server had no `mail` settings, risk detection never emails about those sessions, even after you add the settings. Dismissed sessions follow a different rule: a session that you dismissed becomes the subject of an email only if a later review flags it again.